**Choosing a worker when a self-hosted agent needs memory**

If sessions on your `self_hosted` Claude Managed Agents (beta) environment need a memory store present in the sandbox, the choice of worker matters. The worker is the process on your infrastructure that executes tool calls. Using the `ant` CLI worker leaves stores unmounted, and the C#, Java, PHP, Ruby and Rust SDKs have no support for this. The option that works is `EnvironmentWorker` from the Python, TypeScript or Go SDK.